# Worked example: publishing, then withdrawing, a zipped skill

An admin runs Claude for Microsoft 365 through an LLM gateway and delivers skills from a bootstrap endpoint, which returns a `skills` array that the add-in loads.

**Packaging.** Her first zip file looks like this:

```text
notes.txt
report-skill/SKILL.md
```

The OpenTelemetry collector receives `Bootstrap skill failed to load` with the `reason` `no SKILL.md`. The add-in searches two places: the top of the zip file, and a single folder that holds everything in it. Because `notes.txt` sits outside `report-skill`, neither place qualifies. The same reason would appear for an empty `SKILL.md` or an entirely empty file. She moves the stray file:

```text
report-skill/SKILL.md
report-skill/notes.txt
```

A damaged archive would have produced a different reason. `invalid zip` marks a file that starts like a zip file and can't be read as one.

**Caching.** Reviewing the endpoint's headers, she finds `Last-Modified` but no `Cache-Control`. A cache can store such a response and later answer the add-in with an outdated list, so she adds `Cache-Control: no-store`.

**Withdrawal.** Later the organization retires all of its provisioned skills. She first deletes the `skills` key from the response, and open panes keep the skills they had, which is what the add-in does when the key is missing. Removing every skill takes an explicit empty array:

```http
Cache-Control: no-store

{ "skills": [] }
```